**Can having too many MCP tools enabled actually kill a session, or does it only cost extra? Asking about self-hosted Claude Managed Agents 0.20.0.**

It can do both. Compared with 0.18.0, each model request in 0.20.0 can carry up to 256 KiB more of the MCP tools' input schemas. That additional content can raise what an agent spends, and it applies to each model request.

The more serious outcome is overflow. When a request overflows the context window, the session ends.

One step addresses both risks: enable only the MCP tools that an agent needs. Before you upgrade, go through each agent's MCP tools and turn off the ones that it has no use for.